A recent graduate is weighing a job evaluating commercial risks at AIG. A relative who once did similar work warned him that most of his time would go to collecting information before any real analysis could start. He wants to know whether that still holds.

Anthropic's AIG case study describes a change in exactly that step. According to the study, AIG underwriters used to spend weeks gathering data before starting a risk summary. With Underwriting by AIG Assist, a tool that AIG created with Anthropic beginning with the Claude 2.0 model, they can now begin each review with a curated risk summary and a full audit trail, both generated by Claude. The summary that once came after weeks of collection is available at the start of the review. As of March 31, 2026, the tool was in use in eight AIG business lines.